**Revoking and replacing credentials after a sandbox stop**

Revoking and replacing credentials is the last step of a manual sandbox stop on self-hosted Claude Managed Agents. It covers each credential that the sandbox could read. One example is the environment key of a worker that polls for work. Another credential to consider is the server API key, because code that has it can unpause agents.